**Q: New to this API. If my request to remove someone from an RBAC group fails, where do I look to tell one kind of failure from another? The status number alone doesn't seem like enough.**

Read `error.details.error_code` in the response body. The Claude API's Remove RBAC Group Member endpoint puts its specific error codes there: `rbac_group_grants_owner_access` and `rbac_group_owner_access_unconfirmed` with HTTP 400, and `sandbox_egress_restricted` with HTTP 403. Since two codes share status 400, that field is what separates them.

Those three aren't the only possible failures. Like any method, this endpoint can also return the Claude API's general HTTP errors, so your handler should cover them too. The endpoint is available to Claude Enterprise organizations only.